# How the review instructions for the `ant` CLI are organized

`ant` is the official command-line tool for the Claude Platform, developed in the GitHub repository anthropics/anthropic-cli. The repository's REVIEW.md tells code reviewers what to raise on a pull request (PR) and what to leave alone, using two kinds of lists. One kind names issues to report as Important, in addition to functional bugs. The other names issues that should not be reported.

Most of REVIEW.md is written by a generator. Rules for reviewing the repository's hand-written code go under the heading "This repository's own rules", and a change to any other part of the file belongs in the generator.

The generated list of Important issues opens with the repository's `CLAUDE.md`: a violation of it is reported, and the reviewer quotes the rule that was broken. Two further items concern the scope of a PR. A new public name, parameter or option that the PR description fails to list is Important, and so is a behavior change that still applies when the PR's feature is switched off.

Several items deal with evidence and duplication. A behavior change needs a test that fails before the change and passes after it. When the same logic exists more than once, a fix made to one copy is reported. A hand-written list of fields, variants or names that generated code also carries is reported when a missed member would cause a bug and there is no tripwire test, that is, a test that catches the omission.

The list closes with comments. A comment that restates the code is Important, as is one that runs past three lines on a symbol that is not public.